**Top-level layout of the entity-compliance tracker**

The `compliance-tracker.yaml` file used by the entity-compliance skill, part of Anthropic's claude-for-legal corporate-legal plugin, has three top-level blocks. `metadata` holds the company name and the generated, last-updated and last-audit dates. `custom_jurisdictions` holds manually added US states or countries missing from the skill's built-in reference table and starts empty. `entities` lists the companies being tracked.

```yaml
metadata:
  company: "[Company Name]"
  generated: "[date]"
  last_updated: "[date]"
  last_audit: "[date or null]"

custom_jurisdictions:   # manually added — US states or countries not in built-in reference table
  []                    # populated when a new jurisdiction is encountered

entities:
  - name: "[Entity Name]"
```